**We want Claude Security results in our own tooling. What are the integration options, and can we avoid polling for new issues?**

Two routes let you read and resolve findings. One is the Claude Security API. The other is the Claude Security connector, which uses MCP (Model Context Protocol) and works in Claude and in Claude Code. Both cover reading findings as well as resolving them. For notifications, Claude Security offers a webhook that fires when a new finding is added, so your systems can hear about fresh vulnerabilities without repeatedly asking. Claude Security itself is in beta and available to users on Enterprise plans.